**We've had Zoom meeting creation working for a while and now want to manage registrants and polls too. I figure batch registration and batch polls are limited to the admin write scope. Correct?**

No, both batch APIs appear under the non-admin scope as well. The Zoom plugin for Claude's classic OAuth scopes reference (in `anthropics/knowledge-work-plugins`) lists Perform batch registration and Perform batch poll creation under both `meeting:write` and `meeting:write:admin`. The two scopes share the other registrant APIs too: Add a meeting registrant, Delete a meeting registrant, Update registrant's status and Update registration questions. For polls, each has Create a meeting poll, Update a meeting poll and Delete a meeting poll. For surveys, each has Update a meeting survey and Delete a meeting survey. The descriptions are what differ: "View and manage your meetings" for `meeting:write`, and "View and manage all user meetings" for `meeting:write:admin`.